**Q: No formal eval harness here, just a test suite that exercises our LLM calls. Will a Claude API cost audit accept that?**

It can. The quality bar, the check that separates real savings from regressions, may be the project's eval, its test suite, or outcome checks for its LLM calls. Your test suite is one of the three.

Watch the coverage: an eval validates only the traffic class it covers, so tradeoff levers on uncovered paths stay marked "needs an eval before applying". A developer's manual review gates free wins like prompt caching but never clears a tradeoff.

A project with none of the three can build a minimal eval, which unblocks the tradeoff levers: budgets, effort, model choice and multi-model architectures.